The official Greenhouse MCP server gives Claude access to interviews and scorecards in a Greenhouse recruiting workspace. Its listing in the Claude marketplace says Claude can schedule interviews and update them, and can see interviewers and interview kits. For scorecards, Claude can both read and create them, along with their answers.